**Q: One of our long-standing customers has a linked workspace that's still on Legacy ZDR. How do I switch Enterprise Frontier Safeguards on for it?**

You can't turn it on in that workspace. Enterprise Frontier Safeguards (EFS) is unavailable for a linked workspace, meaning one tied to a single customer's user profile, when it is on Legacy zero data retention (Legacy ZDR).

The route is to create a new linked workspace for the same customer and move their traffic over to it. Turning on EFS in place through the Claude Admin API applies only to existing linked workspaces that are not on Legacy ZDR.